**Sessions dropped mid-turn after a wrapper cleanup**

Marta maintains build infrastructure at a logistics company that runs Claude Code cloud sessions on its own machines. She rewrote her launch script so that Claude Code starts with a short, hand-picked list of environment variables. Now the runner sometimes lets a session go during its first turn and logs `no child output for <n> — releasing`.

Her setup is a self-hosted environment (public beta on Team and Enterprise plans), and her script is a wrapper that the runner starts in place of the Claude Code binary. The missing piece is `CLAUDE_RUNNER_ALIVE_EVERY_MS`. The runner sets it to the interval, in milliseconds, at which the child process reports being alive when a turn starts before the child initializes. A wrapper that rebuilds the environment has to carry it over. It requires v2.1.309 or later on both runner and child.